`ref` selects the revision that Claude Code uses for a `github` or `git` marketplace source, the object that says which repository a plugin marketplace's `marketplace.json` comes from. It accepts a branch, a tag, or the full lowercase SHA of a commit that is on a branch or tag. When omitted, it defaults to the repository's default branch. The SHA form requires Claude Code v2.1.324 or later, and Claude Code refuses it for a marketplace with a reserved name, such as `claude-plugins-official`.